`$.http.stream` lets a mod (plugin code in Claude Code) read a response body as it arrives. It was added in Claude Code 2.1.333, the release that also extended `$.http.fetch` in three ways: `{ base64 }` request bodies, a `timeoutMs` of up to ten minutes, and `redirect: "manual"`.

```
$.http.stream
$.http.fetch
{ base64 }
timeoutMs
redirect: "manual"
```